A finance analyst named Tomás is reviewing a pull request from the engineering team. The change is supposed to cap one colleague's Anthropic spending at five hundred US dollars, but the file says 50000, and he wonders whether someone added two zeros by mistake.

The number is correct. In the `anthropic_beta_spend_limit` resource of the Anthropic Terraform provider (public beta), `amount` is a String holding a non-negative integer decimal, counted in the minor unit of the organization's billing currency. For USD the minor unit is the cent, so "50000" is $500.00.

```terraform
amount = "50000"
```

To confirm which currency applies, Tomás can look at the resource's read-only `currency` attribute. It gives the ISO 4217 code of the organization's billing currency, and that currency is the unit for `amount`. Because the value is an integer string, it is written in quotes and has no decimal point.